**Will graphics in my Claude Code mod work in the terminal, the Desktop app, and VS Code alike?**

No. Each graphic element supports its own set of surfaces:

- `Shader`, a backdrop drawn on the GPU over an `Svg`, works only in the Desktop app.
- `Svg`, an SVG document, works in the Desktop app and VS Code.
- `Raster`, a grid of colored cells, works only in the terminal.
- `Image`, a picture, works in the terminal and the Desktop app. On Desktop it requires Claude Code v2.1.337 or later in the Code tab.

None of the four covers all three apps. For a `Raster` heat map, for example, check `e.surface` in your `ui.render` hook and draw text in apps other than the terminal.